**Is "failed" a good enough error string for a tool result?**

*I catch every exception in my Claude API tool handler and return `"failed"` with `is_error: true`. The flag already says it broke, so does the wording matter?*

It matters, because the flag only signals that something broke, and the text is what Claude has to work with. A bare `"failed"` leaves it guessing. Write a message that covers two things: what went wrong and what to try next.

```json
{
  "type": "tool_result",
  "tool_use_id": "toolu_01A09q90qw90lq917835lq9",
  "content": "Rate limit exceeded. Retry after 60 seconds.",
  "is_error": true
}
```

Here the first sentence names the cause and the second gives the next step. That context lets Claude recover from the error or adapt its approach.